**Q: With the Answering Service Care plugin for Claude, I can see my balance, but payment goes through a link to the Client Portal. Correct?**

Yes, that matches how the plugin is described in the Claude plugin marketplace on claude.com. The listing says users can "see your balance with a secure link to pay in the Client Portal." The Answering Service Care plugin shows the balance, and the link it provides leads to the Client Portal, which is the place the listing names for paying. The description of the link as secure is the listing's own wording. The plugin is made by the company Answering Service Care.